A saved copy, in Claude's Microsoft 365 connector for work or school accounts, is a file or email attachment that Claude stores outside Microsoft 365; the capability is rolling out gradually and isn't available to every organization. Changing a data loss prevention (DLP) policy, a retention policy, or someone's access in Microsoft 365, or deleting the file there, doesn't change the copy. If the organization uses inference hooks, a hook sees the saved file's name and path, not its contents. It can then see text Claude reads from the file.